The "Agents" section is the last topic section of Claude with Amazon Bedrock, a Claude Academy course, and comes just before the final assessment. Its seven lessons are Claude Code in action, Enhancements with MCP servers, Parallelizing Claude Code, Automated debugging, Computer Use, How Computer Use works and Qualities of agents. MCP in the second title stands for Model Context Protocol.